# Troubleshooting: "We Thought Our Claude Setup Removed Safety Review"

**Symptom.** A legal team believes that its Claude configuration has ended safety monitoring or human review, and then learns that it has not.

**Cause 1: treating customer-managed encryption as a review switch.** Customer-managed encryption, which qualifying customers can get, places the encryption keys for Anthropic's retention store in the customer's key management system (KMS). Its scope is key custody. The narrow safety review lies outside what it controls.

**Cause 2: treating a cloud deployment as a monitoring switch.** Claude is offered through AWS Bedrock and Google Cloud Vertex AI for organizations whose policy keeps data within their own cloud environment. These in-tenancy options alter where data lives and who the contracting party is. Choosing one does not by itself turn safety monitoring off.

**What the review consists of.** The exception is very narrow. Automated safety systems process retained data, and they do so only to look for potential harm. Content that the automated system has not flagged cannot be reached by a human reviewer. For content flagged as potential serious harm, a small, designated group of safeguards personnel performs the review. They are contractually bound to confidentiality, their access is limited to need-to-know, and two people must approve review of regulated data categories.

**Resolution.**

1. Correct internal descriptions so that encryption is listed as key custody and Bedrock or Vertex AI as data residency and contracting.
2. Describe human review separately, with the limits above.
3. To confirm whether a person read retained data, use Access Transparency if your organization has it. Each human read produces a tamper-proof log entry, and customers with Access Transparency can retrieve it.

These details describe Claude as of June 2026.